The not installed state on a Claude Connectors Directory listing can show up even when you already have that connector. After the provider changes the endpoint URL of its MCP server, the listing appears as not installed. Adding the connector from the directory at that point, while leaving the original in place, produces two connections: the one you had before and a second one that uses the updated endpoint.